Microsoft 365 appears twice in the connector table of the finance plugin in Anthropic's knowledge-work-plugins GitHub repository. It is the included server for the email category, whose placeholder is `~~email`, and also for the office suite category, whose placeholder is `~~office suite`. A placeholder is the name that plugin files use for whatever tool the user connects in a category. In both rows of CONNECTORS.md, the "Other options" column holds only a dash, so no alternative product is listed for either.